**A launcher's own copy of Claude Code on an SSH host**

A launcher's own copy of Claude Code, such as one built into a container image, is a copy that a corporate launcher on an SSH host runs in place of the engine that Claude Desktop on 3P passes. Where a launcher has to work this way, Claude Desktop accepts the Claude Code version that it passed and up to 30 patch releases after it. It rejects a pre-release build and any release that needs a newer Claude Desktop. Some setups, including Claude Desktop versions before 18.35363.0, accept only the passed version.